`!ManagedWrapper()`, the finalizer in the C++/CLI sample of the Zoom plugin's Windows Video SDK guide, releases native resources in reverse order of creation. The native event handler `m_pHandler` is deleted first. The native SDK object `m_pNative` follows: it is shut down and then deleted. Each pointer is tested for null before deletion and reset to `nullptr` after it.

```cpp
!ManagedWrapper() {
    // Clean up in reverse order of creation
    if (m_pHandler) {
        delete m_pHandler;
        m_pHandler = nullptr;
    }
    if (m_pNative) {
        m_pNative->shutdown();  // SDK cleanup
        delete m_pNative;
        m_pNative = nullptr;
    }
}
```